# From idea to `.plugin` file: the sequence in create-cowork-plugin

The create-cowork-plugin skill, found in the cowork-plugin-management plugin of Anthropic's anthropics/knowledge-work-plugins repository on GitHub, builds a new plugin from scratch through guided conversation. Its steps run in this order.

**Before starting.** The session has to run in the Cowork desktop app environment with access to the outputs directory, which is required for delivering `.plugin` files.

**Phase 1, Discovery.** The goal is to understand what the user wants to build.

**Phase 2, Component Planning.** Claude's task here is to determine which component types are needed. The skill defines a plugin as a self-contained directory that extends Claude's capabilities with skills, agents, hooks and MCP server integrations.

**Phase 3, Design & Clarifying Questions.** Each component is specified in detail.

**Phase 4, Implementation.** All plugin files are created. The standard layout consists of the `.claude-plugin/plugin.json` manifest, a `skills/` directory whose subdirectories each hold `SKILL.md` and `references/`, an `agents/` directory of subagent `.md` files, `.mcp.json` for MCP server definitions, and `README.md`.

**Phase 5, Review & Package.** The user receives the ready-to-install `.plugin` file.

One topic is absent from this sequence by default: `~~` placeholders, which mark tool references that outside users must adapt. The skill tells Claude to introduce them only if the user explicitly says people outside their organization will use the plugin. When external distribution merely seems likely, Claude can mention the option but should not proactively ask about it with AskUserQuestion.